**`GET /v1/organizations/plugins` and served-version data**

`GET /v1/organizations/plugins` in the Claude Enterprise Plugins API returns plugin objects that already describe the served version, meaning the version members receive. Six fields follow that version: `display_name`, `description`, `manifest_version`, `content_scan`, `components`, and `reach`, which is `contained`, `privileged`, `remote`, or `null`. Each object names the served version in `served_version_id` and the newest version in `latest_version_id`. Both IDs are prefixed `pluginver_`. If the two differ, those six fields describe the served version and not the newest one.